# Decision Guide: Skill, Subagent or MCP?

Three of Claude's building blocks are easy to confuse. Skills are folders of instructions, scripts and resources that Claude loads when relevant. Subagents are specialized assistants with their own context windows, system prompts and tool permissions. The Model Context Protocol (MCP) connects Claude to external systems. These questions follow the advice in Anthropic's "Skills explained" guide of March 5, 2026.

**1. Does Claude need to reach something outside the conversation?**
Choose MCP. It covers external data (Google Drive, Slack, GitHub, databases), business tools (CRM systems, project management platforms), development environments (local files, IDEs, version control) and proprietary tools and data sources.

**2. Are you explaining how to use a tool or follow a procedure?**
Write a Skill. Rules such as "when querying our database, always filter by date range first" or "format Excel reports with these specific formulas" are Skill material, whereas getting to the database or the Excel files in the first place is MCP's job. The two are meant to be used together, with MCP supplying connectivity and Skills supplying procedural knowledge.

**3. Will several agents or conversations need the same expertise?**
Put it in a Skill rather than building it into individual subagents. Security review procedures and data analysis methods are the guide's examples. Its reasoning is that Skills are portable and reusable, while a subagent is purpose-built for a specific workflow.

**4. Must the task run independently, with specific tool permissions and context isolation?**
Use a subagent. Expertise that any agent can apply still belongs in a Skill.